# Choosing how to distribute a Claude Code plugin

A Claude Code plugin is a directory of skills, agents, hooks, and MCP servers, usually with a `plugin.json` manifest that names it. After you build one locally, it exists on your machine and nowhere else. Three routes get it to other people, and the choice depends on who those people are.

**A few people you can reach yourself.** Hand them the plugin's directory, or a `.zip` of that directory. This route involves no publishing step. It suits a colleague who wants to try what you made.

**A team that should stay current.** List the plugin in a marketplace of your own. Each teammate adds that marketplace one time and then installs the plugin by its name. From that point they receive the updates you release.

**People on claude.ai and in Cowork.** Submit the plugin to Anthropic's directory. The submission goes through review. Once the plugin passes, people can add it on claude.ai and in Cowork, and it reaches Claude Code through their account.

| Your situation | Route | What the recipient does |
| :- | :- | :- |
| Two colleagues want to try it | Send it directly | Takes the directory or `.zip` from you |
| Teammates need it along with later updates | Your own marketplace | Adds the marketplace once, installs by name |
| Users work on claude.ai or in Cowork | Anthropic's directory | Adds it there after it passes review |

One detail matters for the third route: the same plugin folder installs on claude.ai and in Cowork with a different subset of components than in Claude Code.